After months of using Claude, a graduate student in history has an account set up the way he likes it. It holds memory from his past use, the skills he relies on, and links to several apps. When he considers trying Anthropic's new proactive agent app, his worry is having to rebuild all of that from nothing.

He would not have to. Claude Duet, which Anthropic opened as a research preview on October 21, 2026, carries over three things from a user's Claude account: memory, skills, and connected apps. The connected apps matter for what the agent can do, since Claude in Claude Duet can take action in the apps that the user has connected. The preview is for Pro, Max, and Ultra plans, with waitlist access that starts in the US.